**Q: After running lots of Claude Code background sessions, `.claude/worktrees/` is full of leftovers. What's the proper way to clear it?**

Start in the project directory and let git list the leftover entries, then remove them one at a time:

```bash
git worktree list
git worktree remove <path>
```

That list can be incomplete. Directories that git no longer recognizes are absent from the `git worktree list` output, so you have to remove those yourself. The leftovers exist because deleting a session in agent view, which is in research preview, removes the worktree Claude created for it, but some worktree directories remain on disk.